The webinar "Transform Legacy Systems into Strategic Assets: Code Modernization with AI," from Anthropic and Deloitte, makes a claim about speed in its description. It says that enterprises are using Claude Code, together with tested AI-driven software development life cycle frameworks, to achieve modernization outcomes "in weeks, not years." According to the same description, they do this while preserving critical business logic and reducing risk.